**`new OutputConfig { Effort = ... }` (Claude API, C# SDK)**

The `OutputConfig` object is the container for the effort setting. `Effort` is one of its properties, and the request has no top-level property for it. Inside the initializer, a member of the `Effort` enum is assigned as is: `ApiEnum<string, Effort>` defines an implicit conversion from the enum, so `Effort.High` needs no wrapper or cast.

```csharp
var response = await client.Messages.Create(new MessageCreateParams {
    Model = "claude-opus-5-6",
    MaxTokens = 16000,
    OutputConfig = new OutputConfig { Effort = Effort.High },
    Messages = [new UserMessageParam { Content = "Plan a database migration." }],
});
```